An agent has worked for many turns on Claude Fable 5.2, and the developer wants another model to take the next step while retaining that reasoning. Two destinations allow it on the Claude API. One is Claude Mythos 5.2, since a switch between it and Claude Fable 5.2 preserves reasoning. Outside that pair, the single option is Claude Opus 5.6. Picking anything else, even the previous version Claude Fable 5.1, causes the API to drop the thinking blocks (the stored reasoning) for those turns. A conversation leaving Claude Mythos 5.2 follows the same rule.